Teams on Claude's Team or Enterprise plans that keep code in GitHub repositories gained a new beta option for handling pull requests on November 23, 2026. On that date Anthropic announced that a product covering the review, fixing and approval of pull requests was available in beta on those two plan types. The product is called Claude Ship.